"Migration", as used in SEP-1302 (created 2025-08-05), had a narrow meaning for existing Model Context Protocol (MCP) groups moving to the Working Group and Interest Group model. It involved only acknowledging the SEP and the expectations of each group, plus a methodology for possible eventual retirement. In some cases the retirement was immediate. Once the SEP was approved, each group could be pinged to confirm that it was on board with the migration plan.